**Q: I'm new to this. What did Anthropic say its own staff get out of using Claude in Slack?**

Anthropic's August 28, 2026 post covered three workflows built on Claude Tag, the product that lets people tag @Claude in chat tools like Slack: producing customer-ready collateral, consolidating Slack requests and issue reports, and marketing legal review. The company said each workflow was saving its employees hours or days of work and enabling projects that "simply wouldn't have happened before." That is Anthropic's own claim about its employees, and it came with a caveat. The turnaround times reflect individual employees' experiences with specific tasks, and results vary with the task, the tools connected and how Claude Tag is set up.